Enterprise Frontier Safeguards (EFS) approval is not permanent. After a platform onboards a customer to EFS, Anthropic can withdraw that customer's approval and then refuse the customer's requests in a workspace that has EFS turned on. A platform that offers EFS to its customers should therefore check each customer's status regularly once onboarding is done. Those checks reveal a withdrawn approval sooner than failed requests do.